Your own certificates is a way to set up an MCP tunnel in Claude Enterprise in which you supply the certificate material for the tunnel stack, the software you deploy to run the tunnel. You always create the certificate authority (CA). Creating the server certificate for the stack's proxy is optional: you can issue it yourself, or leave that job to the stack's setup component.